**Q: I've already switched on `workflows` in my agent's `multiagent` block. That's the only opt-in, right? No special header?**

There is a header too. Dynamic workflows and workflow runs in Claude Managed Agents require the beta header `managed-agents-2026-04-01`.

The two pieces do different jobs. The `workflows` setting (`Workflows` inside `Multiagent` in C# and Go) turns dynamic workflows on or off for an agent, meaning it controls whether that agent can write programs that run many agents and then start them as runs. The header is what the beta requires. The feature is in beta on every model, on the Claude API, Claude Platform on AWS, and Claude Models on Google Cloud (Anthropic managed).